# Troubleshooting: input tokens dominate the Claude API bill

**Symptom: the same system prompt and tools are billed on every call.**
Turn on automatic prompt caching first. Add an explicit breakpoint on the static prefix when many independent conversations share it or when prefix layers change at different rates. In a Python SDK request, with `SYSTEM_PROMPT` holding the static text, the breakpoint looks like this:

```python
system = [{
    "type": "text",
    "text": SYSTEM_PROMPT,
    "cache_control": {"type": "ephemeral"},
}]
```

Use the 1-hour TTL (cache lifetime) if calls are more than five minutes apart. Anything dynamic above the breakpoint should move into the newest user turn.

**Symptom: a large reference document rides along in every prompt.**
Move it behind a tool or skill so that the model fetches sections on demand. Leave it in the prompt when each call needs most of the document, or when your eval shows misses on cases that hinge on rules the model has to go looking for.

**Symptom: tool schemas are numerous or heavy.**
Use tool search with `defer_loading`, which defers schemas behind a search step. Below roughly 10K schema tokens, that search step is just overhead.

**Symptom: images, PDFs or large files fill the context.**
Downscale images to what the task needs. For tables and PDFs, use the Files API plus code execution. The code execution sandbox only adds tokens when there is nothing to extract or compute.

**Symptom: user-supplied input has no size limit.**
Use token counting as an ingestion gate, so the size of an input is checked before it is sent for processing.